**Q: When I tell Claude in Slack to post something "every Friday at 3pm," it just uses my local time, right?**

Don't count on that. Claude Tag schedules run in UTC, so the message that sets up recurring work should state the timezone you mean. Write "every Friday at 3pm Pacific" instead of a bare "every Friday at 3pm". A full scheduling message looks like this:

```text
@Claude every Friday at 3pm Pacific, post a digest of this channel: what closed this week, what's still open, and what hasn't moved in five days. Skip anything with a ✅ reaction.
```

The same habit applies to other recurring work with a set time, such as a sweep of open follow-ups "every Monday at 9am Pacific".